Memory, as a context-management pattern for Claude API agents, stores state as files. Claude reads and writes those files in a memory directory, so what it saves survives process restarts and is available in later sessions. Neither context editing, which clears stale tool results and thinking blocks, nor compaction, which summarizes earlier context near the window limit, offers that persistence; both are confined to one session.